Who is using the S3 bucket and the encryption key that you connected for Enterprise Frontier Safeguards? On Claude Platform on AWS, the answer comes from logs in your own AWS environment. An unexpected caller on either resource is a reason to get in touch with your Anthropic account team. Both checks for this beta offering, the one on the bucket and the one on the customer-managed key, are done in AWS CloudTrail.